`embed.embed_documents(["ello"])` embeds one short sample string so that the length of the resulting vector can be measured. The Claude Cookbook tutorial "Claude RAG agents with LangChain v1" (March 14, 2024, Python, langchain-community 0.0.27) runs it because the embedding dimensionality, the number of values in each vector, has to be known before a Pinecone index is created. For Voyage AI's `voyage-2` model, `len(vec[0])` returned 1024.

```python
from langchain_community.embeddings import VoyageEmbeddings

embed = VoyageEmbeddings(voyage_api_key=VOYAGE_API_KEY, model="voyage-2")
vec = embed.embed_documents(["ello"])
len(vec[0])  # 1024
```